# Decision guide: `tls handshake failed` in the MCP tunnel proxy log

This guide covers the proxy of a Claude Enterprise MCP tunnel.

**How often does the line appear?** One occurrence while the connection is being re-established is expected. If every request produces the line, Anthropic is rejecting the certificate that the proxy presents, and four causes need checking.

**Is the certificate authority (CA) active on the tunnel?** Print the CA fingerprint, then open the tunnel's page from **Organization settings > Tunnels** in claude.ai and compare it with the **Certificates** list. An Owner (the Owner or Primary Owner role) opens that page. The remedy depends on the CA's history:

- Your own CA was never added: ask an Owner to add it to the tunnel.
- The CA was revoked or has expired: replace the tunnel's CA.

**Does the route's name contain an underscore?** Wildcard certificates don't cover underscores. Change the name to use hyphens and apply the change. Renaming the route also changes the connector URL, so add the connector with the new URL.

**Has the server certificate expired?** Follow the troubleshooting procedure titled "The server certificate expired or didn't renew."

**Do you supply your own certificate?** It may miss one of the requirements. Check the server certificate, then renew it with a certificate that passes the check.

When none of these fixes works, contact your Anthropic account team. Read through the log lines before sharing them, since logs can contain sensitive data. Then send those lines together with the tunnel's ID and domain, the failure time, and the output of the tunnel client's `doctor` command.